Building an independent verifier for the Access Transparency transparency log (beta, Compliance API) involves three kinds of work, and each has a public reference. To canonicalize the JSON of a leaf, the entry that represents one event, a developer follows RFC 8785. Hashing the Merkle tree and checking inclusion or consistency proofs is covered by RFC 9162. Parsing what the log serves, namely checkpoints, tiles, and entry bundles, depends on two documents, C2SP signed note and C2SP tlog-tiles. That makes four specifications in total.